Analyzing contracts while traveling and conducting market research ahead of a meeting are two complex problems that Anthropic says Claude can help users tackle from an Android device. Anthropic put both examples under the heading "advanced reasoning" on July 16, 2024, when it introduced the Claude Android app together with access to its Claude 3.5 Sonnet model.